A string goes in and a list comes out: a Claude Messages API request can send `"Hello, Claude"` as bare text, yet the reply arrives as an array of blocks like `{"type": "text", "text": "Hello!"}`. Requests may use an array of blocks too. Beside that array, the response has an `id` (for example `msg_01XFDUDYJgAACzvnptvVoYEL`), plus `type`, `role`, `model`, `stop_reason`, `stop_sequence` and `usage`. The field that holds the string or the blocks, in both directions, is named `content`.